# Runbook: release week for a cheaper Claude API configuration

Use this runbook once a winning configuration exists. The keep-or-revert decisions behind it were already made locally, from eval results.

**Before cutover**

1. Request approval for a shadow-run, meaning a run of the new configuration on live traffic ahead of the switch. State in the request that production spend will roughly double while it is active. An approved eval budget does not cover it.
2. Complete the shadow-run, then cut over.

**After cutover**

3. Leave the eval running.
4. Check that the traffic is attributable to this application. A shared API key is the case to watch, and savings can be confirmed only where attribution holds.
5. Confirm the savings in the usage and cost reports, with a "before" period and an "after" period that pass every check in this table.

| Check | Requirement |
|---|---|
| API | Both periods are read from the same one |
| Bucket width | Identical on both sides |
| Start and end | Each falls on a bucket boundary |
| `ending_at` | At or before a `data_refreshed_at` value you have already seen |

**If someone asks for numbers on the day itself**

- *Tokens:* a Console organization can query `usage_report/messages` for both periods using hourly buckets.
- *Dollars:* the legacy reports have no figure for today. Read it from `/analytics/cost`, and wait until that endpoint's `data_refreshed_at` covers the before period and the after period. Until it does, report the dollar comparison as pending.